**New here. What happens if I send plain text to Anthropic's Text Completions API with no Human or Assistant markers? Does Claude just work it out?**

No, the request results in an API error. The Text Completions API takes one prompt string, and that string needs both a `\n\nHuman:` turn and a `\n\nAssistant:` turn. A prompt that has them looks like this:

```
"\n\nHuman: What is retrieval augmented generation?\n\nAssistant:"
```

Leave those turns out and you get an error instead of a completion. This behavior is as described in the evaluation answers of the Claude Cookbook guide "Retrieval augmented generation", published July 2, 2024, so it reflects the API at that date.